**Q:** Spinning up a staging workspace on Claude Platform on AWS. Can I select our existing KMS key while creating it? The key's policy names specific workspaces.

**A:** Not with a policy like that. A workspace receives its compartment ID and ARN only at creation, so for customer-managed encryption keys (CMEK) the order is:

1. Create the workspace without the key.
2. Edit the key policy, updating whichever lists it has. The compartment ID goes in the `StringEquals` entry, and the workspace ARN goes in each `aws:SourceArn` array.
3. Attach the key, which is permanent.

The ARN has this form, where the workspace ID starts with `wrkspc_`:

```text
arn:aws:aws-external-anthropic:<REGION>:<AWS_ACCOUNT_ID>:workspace/<WORKSPACE_ID>
```

Keep every workspace that the key is already attached to in each list.